After a sales reorganization, a revenue operations manager wants a script that creates new teams, renames some, moves others under a different parent, and retires a few. Three OAuth scopes cover this work in Zoom Revenue Accelerator, according to the granular-scopes reference in the Zoom plugin from Anthropic's knowledge-work-plugins repository. The scope `zra:write:team:admin` is listed for Create Team, for Grant additional access to current team and for Grant additional access to target teams. The scope `zra:update:team:admin` is listed for Update Team name and Move team to new parent. The scope `zra:delete:team:admin` is listed for Delete Team, and also for Remove additional access from current team and Remove additional access from target teams. Removing access thus shares its scope with deleting a team.